An invoice-processing tool sends a 1075x1520 scan of an A4 page to a Claude model on the standard resolution tier. Claude reports a table corner at (462, 653.5), but cropping the scan there misses the table.

The reported point is a position in the resized page. Standard-tier limits (`max_edge=1568`, `max_tokens=1568`) shrink this scan to 924x1307. Dividing the point by that size yields relative coordinates, here 0.5 on each axis, and multiplying by the original size puts the corner at (537.5, 760.0).

In general Python code, a helper call `to_relative_coordinates(462, 653.5, 1075, 1520)` computes the resized size from the upload's dimensions and does the division. Written out for this page, the arithmetic is:

```python
rel_x, rel_y = 462 / 924, 653.5 / 1307
print((rel_x * 1075, rel_y * 1520))  # (537.5, 760.0)
```